**Q: Any special deal for the Claude Fable 5.2 release?**

Yes, for a while. The Claude Fable 5.2 launch offers give subscribers on eligible paid plans extra Fable usage for a limited time after the Fable 5.2 launch. They are restricted to eligible plans, so confirm that yours qualifies before counting on them.

Outside the offers, normal rules apply. The Pro plan and standard Team seats don't include Fable 5.2 or Fable 5.1 in their usage limits and run them on pay-as-you-go usage credits. The launch offers are also distinct from the earlier Fable 5 promotion, which ended on July 19, 2026 and never covered Fable 5.2.